A stateful app that can't run multiple versions needs every pod stopped before new ones are created, which the Recreate strategy does:

```yaml
strategy:
  type: Recreate
```

Standard deployments and minor updates can instead use gradual replacement, the default strategy, known as RollingUpdate:

```yaml
strategy:
  type: RollingUpdate
  rollingUpdate:
    maxSurge: 1
    maxUnavailable: 0
```

Both recommendations and both snippets belong to Kubernetes Operations, an example skill in the enterprise-devops sample plugin that plugin-dev presents in anthropics/claude-plugins-official.